The Contract Reviewer example shows how a Claude Managed Agents (beta) agent with dynamic workflows is told when to start a run. Its system prompt reads:

```text
You review contracts. When you're asked to review more than a few contracts, start a workflow run that reads them in parallel and combines the findings. Review one or two contracts yourself, without a run.
```

Three sentences do three jobs: the first sets the role, the second names the trigger and the shape of the run, and the third keeps small requests out of a run.